The limit of 450 changes per request on the IP allowlist endpoints of the Claude Admin API (beta) means larger updates are split into several writes. Each added or removed range is one change. Read the list, pick up to 450 changes toward the target, send the list with them, and repeat from the response until it matches. Add ranges before removing those they replace, and keep your own address in every write, because each saved list takes effect. If the list is full, first remove ranges nothing uses or combine several into a broader one.